An Enterprise Admin API key's reach over Claude Enterprise groups follows from what kind of key it is. A key issued for one organization may hold the group scopes, `read:rbac_groups` and `write:rbac_groups`, and it reaches the groups available to that organization. A key that works across all organizations under the parent reaches every group.